# Briefing: The Chart Set for an Initiation Report

Chart Generation is Task 4 of the initiating-coverage skill, which lives in the equity-research plugin of Anthropic's financial-services GitHub repository. Following `references/task4-chart-generation.md`, Claude creates between 25 and 35 professional financial charts, saved as PNG or JPG at 300 DPI. Fewer than 25 is not acceptable, and neither are low-quality or placeholder images.

**The required 25** fall into six groups:

- Investment Summary contains chart 01.
- Financial Performance contains charts 02, 03, 04, 10, 11, 12 and 14.
- Company 101 contains charts 05 through 09, plus 15 and 16.
- Competitive/Market contains charts 17 and 18.
- Scenario Analysis contains chart 13.
- Valuation contains charts 28 through 34.

**Four of these are singled out as mandatory**, each with a prescribed chart type. Chart_03 shows revenue by product as a stacked area chart. Chart_04 shows revenue by geography as a stacked bar chart. Chart_28 presents the sensitivity of the discounted cash flow (DCF) valuation as a 2-way heatmap. Chart_32 is the valuation football field, which draws the valuation ranges as horizontal bars.

**Ten optional charts**, numbered 19-27 and 35, can raise the total to anywhere from 26 to 35. Examples include customer acquisition, unit economics and product roadmap.

The count matters for the next stage. Task 5, Report Assembly, embeds every chart that Task 4 created, all 25-35 of them, in the final report. The skill's stated reason is visual density, at roughly one chart for every 200-300 words of text.